Hannah manages a logistics company's laptops and pushes every app setting centrally. Sales has asked for Claude-made pitch presentations and the product team wants mockups, and she would like to deliver both the way she delivers everything else.

Claude Desktop on third-party (3P) accepts the Design and Slides settings as keys in an MDM configuration or in a bootstrap server response. To enable both features, Hannah sets:

```json
{
  "artifactsEnabled": true,
  "artifactsDesignEnabled": true,
  "artifactsSlidesEnabled": true
}
```

For only one feature, she leaves out the other's key. A slides-only rollout, for example, omits `artifactsDesignEnabled`. She must keep `artifactsEnabled` at `true`, because `artifactsDesignEnabled` and `artifactsSlidesEnabled` work only while it is. Design and Slides require Claude Desktop 4.16336.0 or later and stay off by default.